The header's `alg` in a Sign in with Claude (beta) ID token names the signing algorithm, and hand-written verification compares it with a known value. That value is the **ID token signing algorithm** on the app's **Settings** tab in the Claude Console. A token with any other `alg` is rejected. The single exception is an algorithm switch, during which the app accepts ES256 and RS256 alike.